**A confirmation before continuing an old conversation**

Mei was halfway through a supplier comparison in claude.ai when her company moved off Claude Enterprise. She opens the imported chat in Claude Desktop on 3P, types a follow-up question, and sees a request to confirm instead of an answer. She messages IT to ask whether something broke.

Nothing did. Claude Desktop on 3P is the desktop app that routes model inference through a provider the organization configures, and it asks for confirmation when a user sends the first message in an imported chat. Mei clicks "Trust and resume" to continue. The reply then comes from her company's configured provider, not from claude.ai, even though the conversation began there. The provider can be Amazon Bedrock, Google Cloud's Agent Platform, Microsoft Foundry, or the company's own LLM gateway.